`create`, `retrieve` and `results` are the three methods of `client.messages.batches` that carry a message batch (a group of asynchronously processed Claude API requests) from start to finish in the Anthropic Python SDK. `create` submits the list of requests. `retrieve` takes the batch ID and is called repeatedly until processing has ended. `results` takes the same ID and yields the outcome of each request.

```python
import time

message_batch = client.messages.batches.create(requests=requests)

while client.messages.batches.retrieve(message_batch.id).processing_status != "ended":
    time.sleep(60)

for result in client.messages.batches.results(message_batch.id):
    print(result.custom_id, result.result.type)
```

Here `client` is `anthropic.Anthropic()` and `requests` is a list of `Request` objects.